Wen operates several Model Context Protocol (MCP) servers in production. A teammate forwards news of an accepted proposal about releases, and Wen opens a ticket to audit the servers for breaking changes.

The ticket can be closed. MCP SEP-3398 (Release Cycle Updates, accepted 2026-10-14) is a Process proposal that changes how people contribute to the specification and how releases are scheduled. It introduces:

- no protocol messages,
- no schema changes,
- no version-negotiation changes,
- no new requirements for deployed clients and servers.

Existing date-based specification versions remain valid, and protocol versions keep their date-based format. Wen's servers and the clients that connect to them need no code or configuration change because of SEP-3398. The part that touches Wen's planning is the schedule: specification releases every six months, generally on the last Tuesday of March and September.